JSON outputs (`output_config.format`) combined with server tools on the Claude API call for a different parsing routine. With a server tool such as web search, the JSON to read is in the last `text` block of the response. An earlier block can hold JSON or text that a model such as Claude Opus 5.6 (`claude-opus-5-6`) wrote around the tool call. The parse helpers in the Python and TypeScript SDKs read the first `text` block, so these requests should go through `client.messages.create()`, with application code selecting the final `text` block.